Seeing who is on your Claude team

Every quarter, Jin-ho, the operations lead at an architecture practice, emails all staff to ask who has access to Claude. He copies the replies into a spreadsheet, chases the people who forget to answer, and still isn't sure that the result is complete.

Claude already keeps this list. On a Team or Enterprise plan, Admins and Owners can view all members of a team by navigating to Organization settings > Organization. Jin-ho holds the Admin role on the practice's plan, so he can open that page and read the membership directly, with no survey needed.

If the office bookkeeper, a regular member, wants the same information for a budget review, she can ask Jin-ho or another Admin or Owner to look it up there.